Ali Green manages growth for an online course business and thinks of his customers in groups, such as trial users and power users. Before surveying anyone, he wants to define those groups, see who falls into each, and retire old ones.

In the august connector for Claude, such groups are called segments, and surveys of digital twins (august's models of a company's users) can go to whole segments. The connector lists five segment tools and two organization tools:

```
create_segment
get_segment
get_segment_members
list_segments
archive_segment

create_organization
list_organizations
```

As the names suggest, Ali would look to `create_segment` for a new group, `get_segment_members` for its membership, and `archive_segment` for one he no longer uses. `get_segment` and `list_segments` cover looking up one segment or all of them. For organizations, the connector offers only the create and list tools.